marketing-monday, the weekly growth briefing skill in Anthropic's Small Business plugin, warns Claude not to read expenses or margin from the QuickBooks P&L (profit and loss) summary. The summary's `totalExpenses` field can be zero even when real expense rows exist. The skill says to total the rows, or `monthlyBreakdown`, instead. The plugin documents this problem as Trap 2 in `shared/quickbooks-report-traps.md`.